**Q: Tool clearing on the Claude API removes results. Can it remove the arguments the model sent, too?**

Yes. Context editing (beta `context-management-2025-06-27`) prunes stale content from an agent loop, and its `clear_tool_uses` edit has an option named `clear_tool_inputs`. On its own, the edit removes older tool results and leaves a short placeholder so the model still knows the call happened. Setting `clear_tool_inputs` also drops the call's input parameters, meaning the arguments passed to the tool. The edit remains trigger-based: clearing happens once the conversation crosses the token threshold you set. Each clear also invalidates the prompt cache from the edited point forward, so keep the trigger high enough that clears are infrequent.